The Delete file endpoint of the Compliance API misses one copy when the file was uploaded to a claude.ai chat that has code execution turned on. Such a chat keeps a copy of the upload for running code, and Delete file does not remove that copy. A Claude Enterprise organization clears it by deleting each chat that uses the file. Chat deletion through the Compliance API is permanent and also removes the chat's messages and the files attached to them.